Months ago, a developer building a browser-testing agent wrote a small custom tool called `wait` that sleeps until a page loads. He now wants slow test suites to run in the background and assumes his existing tool can cover the pausing.

It can't. Async tools on the Claude API, where a slow custom tool call gets an immediate running result and its output later, depend on the platform's own wait tool:

```json
{ "type": "wait_20261101", "name": "wait", "max_wait_seconds": 600 }
```

A custom tool named `wait` doesn't count as this wait tool, and `tools` can't hold both. He gives his tool another name, for example `pause_for_page_load`, and then adds the entry above alongside it. He also needs a model that supports async tools and his own tool loop.